**Q: How do I control the path where the agent finds my data? I want it at `/data.csv` as soon as a Claude Managed Agents session starts (PHP SDK).**

Set `mountPath` on a file resource in the `resources` argument of the beta session create call. You need the `$file` returned by `$client->files->upload()`, plus an existing agent and environment:

```php
use Anthropic\Beta\Sessions\BetaManagedAgentsFileResourceParams;

$session = $client->beta->sessions->create(
    agent: $agent->id,
    environmentID: $environment->id,
    asyncTools: ['type' => 'enabled'],
    resources: [
        BetaManagedAgentsFileResourceParams::with(
            fileID: $file->id,
            mountPath: '/data.csv',
        ),
    ],
);
```

`fileID` says which uploaded file to mount, and `mountPath` says where it goes in the session. Use PHP SDK 1.0.0 or later for this form, since earlier versions require a `type:` argument on most `::with()` calls.